# Decision guide: MCP toolset or custom tool in Claude Managed Agents?

Claude Managed Agents has three extension patterns: custom tools, `resources=` mounts and MCP toolsets. When the goal is to let the agent call an outside service, the choice is between an MCP toolset and a custom tool.

**What an MCP toolset is.** It points the agent at an external server that implements the Model Context Protocol (MCP). The agent calls that server's tools directly from inside its sandbox. Anthropic proxies each call, the server responds, and the agent keeps going. Your application is not in the path.

**Question 1: where can the service be reached from?**

- If it is reachable over the public internet with a bearer token, an MCP toolset will work.
- If it is reachable only from inside your own network, use a custom tool instead.

**Question 2: do you want to avoid relaying every call?** When the agent needs to talk to a SaaS API without round-tripping each request through your application, an MCP toolset is the pattern to pick over custom tools.

**Question 3: is there an MCP server to point at?** For public SaaS products the answer is usually yes. The vast majority of public SaaS APIs either already have an MCP server or can be wrapped in one in an afternoon. GitHub, Slack, Linear, Stripe, Notion, Salesforce and Asana are all good candidates.

| Service the agent needs | Reachability | Pattern |
|---|---|---|
| Linear | Public internet, bearer token | MCP toolset |
| Stripe | Public internet, bearer token | MCP toolset |
| An inventory service on your private network | Internal only | Custom tool |

One app can face both cases, so apply the reachability test to each service separately.